`auto_connect` is a manifest key for the Claude Office add-in that controls whether users see the connection form. By default, once every field for a provider is set in the configuration, users skip the form and land straight in chat. Passing `auto_connect=0` when generating the manifest changes this, so that users first see the form, already prefilled, and connect with one click.

```bash
auto_connect=0
```